An engineering manager planning her team's next sprint hears that agents built on the Claude Platform can now run code on a company's own machines and reach its internal systems. She wants to know whether her team can start this week or has to wait for approval.

The answer differs by feature. On May 19, 2026, Anthropic announced two additions to Claude Managed Agents. Self-hosted sandboxes, which let an agent execute tools on infrastructure the customer controls or with a managed sandbox provider, were released in public beta. MCP tunnels, which connect agents to Model Context Protocol (MCP) servers inside a private network, were released in research preview, and getting started with them requires requesting access. She can schedule the sandbox work against the public beta and submit the MCP tunnels access request early.